The single word "Claude" is an allowed label under the branding guidelines for Claude Managed Agents (beta), with one condition attached. It may be used when it sits within a menu that is already labeled "Agents". A partner whose interface has such a menu can list the entry as just "Claude", without adding a second word to the name.